**Memory that lasts across Claude sessions**

Keeping memories available after a session ends, so that a later session can draw on them, is the purpose of one plugin on the Claude marketplace. According to its listing, it pairs hooks meant to keep recall quality improving with a skill on good use of memory, and it adds session capture that a user must opt in to. The memory itself is provided via Kemory, and the plugin is called the Kemory Plugin.